**Q: How do I stop my agent's first call from thinking so the first token shows up faster? I'm deciding between Sonnet 5.5 and Haiku 5.5.**

On the Claude API there are three ways to keep the first call from thinking, and two are model-specific. Lowering effort is the general option. On Sonnet 5.5, use `between_tools`. On Haiku 5.5, turn thinking off. This matters for time to first token, the wait before any response appears: in the Claude Cookbook's latency optimization eval (November 2, 2026), the phone line's first token came down to whether the first call thought. Lower effort trades some accuracy for speed, so check the result against your quality bar.